**The receiver is healthy again; is a daily job enough?**

Your server has come back from an outage, and the next scheduled review is hours away. Run one now. The end of an endpoint outage is one of three moments when users of organization webhooks (Claude API, beta) should check for events that never arrived. The other two are turning an endpoint back on and first adding event types to it. This check is called a catch-up, and these extra runs supplement a recurring one, such as a daily run.